**Q: I'm new to plugins. After adding Tavily to Claude Code, I have to type a special command every time I want a web search, don't I?**

No command is required. According to the Tavily plugin's listing in the Claude marketplace, once the plugin is installed you can ask Claude to search the web and it will use Tavily automatically. The listing suggests prompts in everyday language, including "extract the content from this URL" and "research the competitive landscape for AI code editors and cite your sources". Another of its examples is "search for the latest developments in quantum computing". If you prefer to call a skill by name, direct commands such as `/tavily-search` are also available.